**Q: A customer is offboarding and we've already deleted their tokens from our store. Is there still a way to end their link to our app in Claude Platform OAuth?**

Yes. The Claude Platform OAuth (beta) revocation endpoint implements RFC 7009 token revocation and additionally accepts a connection ID or a user profile ID. Send exactly one of `token`, `connection_id`, or `user_profile_id`; none or more than one returns `invalid_request`.

```bash
curl https://auth.claude.com/v1/oauth/revoke \
  -H "Content-Type: application/x-www-form-urlencoded" \
  --data-urlencode "client_id=$CLIENT_ID" \
  --data-urlencode "client_assertion_type=urn:ietf:params:oauth:client-assertion-type:jwt-bearer" \
  --data-urlencode "client_assertion=$CLIENT_ASSERTION" \
  --data-urlencode "connection_id=$CONNECTION_ID"
```

A connection ID starts with `ocon_`. If a user profile has too many connections for one request, some may have been ended, and you end the rest by sending each `connection_id`.